**Q: where is the list of logged-in devices in claude? I looked for "Active sessions" and can't find it**

It's in your account settings, and the heading has two possible names. To get there in Claude:

1. Click your profile icon in the bottom-left corner.
2. Go to Settings > Account.
3. Scroll to the Active sessions section.

If you have the updated Settings layout, that section is called "Where you're logged in" instead of "Active sessions," which may be why you missed it. Under either name, it lists the devices and browsers where your Claude account is currently logged in.